**Q: Launch is close. We dropped Claude's effort level on our report summarizer and it looked fine. Can we roll that level out to our code review feature without more checks?**

Test the code review feature first. Effort, the parameter that controls how many tokens Claude spends on a response, has an impact that varies with the type of task. A level that holds up for summaries tells you little about code review. Evaluate performance on each specific use case before you deploy.

Model changes can call for the same step. Claude Sonnet 5.5 calibrates its levels differently from Claude Sonnet 5, so when moving between them, run a fresh effort sweep on your evals instead of reusing the old setting.